**Our team moved Claude Code over to the Claude API that Anthropic runs through our Google Cloud project. What do we give up by doing that?**

That offering is called Claude Models on Google Cloud (Anthropic managed). With it, these Claude Code features can't be used:

- Fast mode in the Code tab of Claude Desktop
- Remote Control
- Cloud sessions
- MCP connectors from claude.ai
- Channels
- The `/design-sync` and `/import` commands
- Server-managed settings

Don't treat that as the complete list. Claude Code's feature availability summary has a **Google Cloud (Anthropic managed)** tab, which shows additional features that are either unavailable or only partially supported with this provider. Check it before your team plans a workflow around a particular feature.